The migration guide kept in the `anthropic-sdk-python` repository covers one upgrade of the Anthropic Python SDK in detail: the move from `0.x` to v1. It goes through the upgrade command, the environment requirements, the switch to `httpx2` and the APIs that v1 removed. It does not give the steps for version 2 of the SDK. For that upgrade it points to a separate migration guide, which is part of the Claude API docs.